**I'm new to multi-turn chats on the Claude API. My app tidies up old messages before resending the history, and Claude Sonnet 5.6 sometimes returns a 400. Could the cleanup be the cause?**

Yes, if your requests also return the model's thinking blocks, the parts of a response that hold its reasoning. With Claude Sonnet 5.6 (`claude-sonnet-5-6`), changing earlier turns of a conversation can lead to a 400 error when thinking blocks are sent back with it. Adaptive thinking, where the model decides how much to think, is always on for Sonnet 5.6.

The topic to read is preserved thinking, which explains why such edits can fail: https://platform.claude.com/docs/en/build-with-claude/preserved-thinking

Check whether the failing requests are the ones that combine rewritten history with returned thinking blocks.